**Q: I fetched a bearer-token credential from a Claude API vault and the `auth` block has no token in it. Did it fail to save?**

A missing token is the expected result when you retrieve a credential. The Claude API's beta Retrieve a Credential endpoint (`GET /v1/vaults/{vault_id}/credentials/{credential_id}`) never returns sensitive credential fields. Anthropic's sample response behaves the same way, and its `auth` object holds just two fields:

```json
"auth": {
  "mcp_server_url": "https://example-server.modelcontextprotocol.io/sse",
  "type": "static_bearer"
}
```

The `type` of `"static_bearer"` tells you the kind of authentication, and `mcp_server_url` gives the address of an MCP (Model Context Protocol) server. No token value is shown, so its absence in your response is not by itself a sign that something went wrong.